**The iMessage plugin and community plugins in Claude Code**

The iMessage plugin for Claude Code ships in `claude-plugins-official`, the official marketplace. Community plugins have a different status. The "ralph-wiggum" plugin is one example: like other community plugins, it is neither reviewed nor sanctioned by Anthropic. Anyone working in a managed environment should check with their administrator before installing third-party plugins.